Before recommending any AI training to her faculty, a college dean named Farah wants to know who devised the method and what it rests on. She is wary of material with no academic origin.

The Claude Academy course "AI Fluency: Framework and foundations" has a documented lineage. Its basis is the AI Fluency Framework, developed in 2023-2024 by two professors: Rick Dakan of Ringling College of Art and Design and Joseph Feller of University College Cork. They drew on their research into how AI tools like Claude were transforming creative and business processes. Anthropic partnered with them to build the course on that framework and its four competencies, Delegation, Description, Discernment, and Diligence. Farah may also care that the framework has already informed undergraduate and postgraduate courses at both institutions, as well as staff training initiatives and community outreach events.